A 30-day FDA review period comes before a drug or biologic study can start, and the investigational new drug application (IND) has to be filed before Phase 1 trials begin. No investigational drug or biologic escapes that filing, in contrast with devices, where a study judged non-significant risk (NSR) proceeds on IRB approval without FDA IDE approval. These statements belong to Step 2B.4, on IND requirements, of the clinical-trial-protocol skill, which Anthropic maintains in the anthropics/healthcare GitHub repository.